Optimizing cost, performance and accuracy across both free and paid users, while adding features and functionality without compromising on cost, was the result Anthropic attributed to using several Claude models together rather than one. In Anthropic's customer story, the models were Claude 3 Haiku, Claude 3 Opus and Claude 3.5 Sonnet, and the company using them was Perplexity, a conversational answer engine that combines large language models with internet information.